**Q: If I fill in the "Instructions for Claude" box, does that affect just the chat I have open, or everything?**

It affects everything. Instructions for Claude are account-wide settings, and whatever you add there is applied to all of your conversations with Claude. The setting holds general instructions that Claude should consider in its responses. Because of that reach, write only things you want considered whatever the topic. Guidance that matters for a single project fits better in project instructions, which apply only to chats within that project.